**Which SDKs leave the per-event map to me?**

*I assumed all the Claude Managed Agents accumulator helpers behave identically, so my PHP service has no lookup by event. A colleague on Ruby says hers needs none. Are we both fine?*

She is fine, but you need a map. For event deltas (live text previews, in beta), every SDK's helper handles the content-block `index`, but the helpers differ in who tracks the event:

- **Go, Java, Ruby, C#:** the helper also keys the accumulating preview by the event's `id` (`ID` in C# and Go).
- **Python, TypeScript, PHP:** you keep that map and fold each delta into the entry for its `id`.

The lookup key is dependable. `event_start.event.id`, each `event_delta.event_id` and the buffered `agent.message`'s `id` all hold the same value.